**Can one request tell me which Claude products each person's spend went to? We're on Claude Enterprise and still use the old per-user report.**

It can once you switch to the beta Usage and Cost Analytics API. There, `actor` (the identity that made a request) or `actor_type` can be grouped together with other dimensions, on both the usage and the cost endpoint, and that is one of the reasons to leave the legacy Claude Enterprise reports. This Python call returns September's cost per user and product:

```python
import anthropic

client = anthropic.Anthropic()

rows = client.beta.organization.analytics.cost.list(
    starting_at="2026-09-01T00:00:00Z",
    ending_at="2026-10-01T00:00:00Z",
    actor_types=["user_actor"],
    group_by=["actor", "product"],
    limit=100,
)
```

The `actor_types` filter keeps the rows to users. The SDK fetches further pages as you iterate, so `limit=100` is only the page size.